The Managed Agents API, which includes cloud environments (the `type: cloud` sandbox configurations in which an agent runs), is available on three platforms. They are the Claude API, Claude Platform on AWS, and Claude Models on Google Cloud (Anthropic managed). The status is beta on each of the three, and requests need the beta header `managed-agents-2026-04-01`.